The SDK is the tool to pick over an `ant` shell session loop when application code drives a Claude Managed Agents session (beta). The shell loop is a script that opens `ant beta:sessions:events stream` in Anthropic's `ant` CLI, sends a message and reads events, and it fits interactive exploration and demos. Three needs call for the SDK instead: reacting to `agent.tool_use` or `agent.custom_tool_use` events, reconnecting after the stream drops, and deduplicating streamed events against `events.list`. Typical SDK calls for this work are `sessions.create()`, `events.stream()` and `events.send()`.